**Setting `mcpWriteToolsAlwaysAllowEnabled` late**

`mcpWriteToolsAlwaysAllowEnabled`, set to `false`, limits approvals of local Microsoft 365 connector write tools in Claude Desktop to one task or Code session. Timing matters. If it is the only key an administrator sets, and it is set after devices update to 20.12914.0 or later, scheduled tasks in the Claude tab still use each **Allow for all tasks** approval that a user already gave. The key should be set before devices update.